The `iss` claim of a Microsoft Entra token names the issuer, and Claude API Workload Identity Federation requires it to match the federation issuer's registered `issuer_url` exactly. In a v2.0 token, `iss` is `https://login.microsoftonline.com/<TENANT_ID>/v2.0`, so the issuer record for that tenant contains this line:

```json
{
  "issuer_url": "https://login.microsoftonline.com/<TENANT_ID>/v2.0"
}
```

Check the decoded `ver` claim as well. A value of `1.0` marks a v1.0 token, which follows the v1.0 setup instead of the v2.0 one.